Color coding that survives sorting is possible in a Google Sheets review grid if each data column has a hidden `_state` column and conditional formatting rules read from it; this is also cleaner than formatting cell by cell. For readable pivot tables, conditional counts and other downstream formulas, each column gets a named range. Both techniques appear among the Sheets-specific advantages in the output spec of the tabular-review skill, in the corporate-legal plugin of Anthropic's claude-for-legal repository.